**Q: Encryption is a backend thing, so our staff won't notice when we add our AWS key to Claude Enterprise. No announcement needed, right?**

They may well notice. Adding a customer-managed encryption key (CMEK) on Claude Enterprise turns off or changes some features, and this affects every user in the organization. Find out which features are affected before you begin, and tell your users what changed once the key is in place.

If you'd like to see the effects beforehand, try CMEK in a separate organization. Experimenting in your main one is a poor idea because adding the key can't be undone: an organization gets only one key, and it can't be removed or replaced later.